A developer at a marketing agency is building an agent that updates campaign tasks in the team's project tracker. The tracker requires a login, and the developer needs somewhere to keep the tokens.

In Claude Managed Agents, vaults store the credentials that Model Context Protocol (MCP) servers require. An MCP server gives an agent tools for another system, such as this tracker. If it uses OAuth, the tokens go in an `mcp_oauth` vault credential.

A self-hosted Claude Managed Agents server has two requirements. It refuses the credential unless it has an encryption key or a secret manager; the Kubernetes and Docker Compose installs set the key. The token endpoint's exact hostname must also be on the allowlist beside the MCP host:

```yaml
mcp:
  allowed_hostnames:
    - mcp.example.com
    - auth.example.com
```

Without that entry, the server can't refresh the access token, and the agent loses access when it expires.